A sports-statistics bot starts with a small output budget for quick lookups, and its developer wants more room for the write-up that follows. She doesn't want to copy messages and tool results around by hand to get it. The Python SDK's tool runner, a beta helper that executes Claude's tool calls in a loop, provides `set_messages_params()` for changing request parameters such as `max_tokens`.

```python
for message in runner:
    runner.set_messages_params(lambda params: {**params, "max_tokens": 2048})
```

Here `runner` was created with `client.beta.messages.tool_runner(...)`. In Python this call doesn't take over message history, so the runner goes on appending the assistant message and tool result automatically. The TypeScript SDK behaves differently: its `setMessagesParams()` marks state as modified, and that iteration's assistant message and tool result are dropped.